**`copy()` on platform clients**

`copy()` is overridden by every platform client in the Anthropic Python SDK. Each client also sets `with_options = copy`, and it builds the copy in one of two equivalent ways:

```python
with_options = copy

self.__class__(...)   # one way to build the copy
super().copy(...)     # does the same; used by AnthropicAWS
```

The SDK's CLAUDE.md contributor guide explains that this is how the client's own auth survives a copy. It adds that a new client, or a new constructor argument, needs the same treatment.